**Create with Claude**, an item in the plugins **Add** menu of claude.ai and the Claude desktop app, starts a new conversation, or a new Cowork task in the desktop app. A request to create a plugin is already filled in, and the user sends it. The option fits a user who can describe the task that the plugin should handle but doesn't want to write skill files. A plugin packages skills, commands, and connectors.